After going back and forth with Claude about what a coin check should cover, a teacher plans to share the result with her grade-level team. She would rather her colleagues not read leftovers from that chat in the guide.

The `k12-check-for-understanding` skill in Anthropic's anthropics/k12-teacher-skills repository requires both files, student and teacher, to read as though the check simply exists. Phrases such as "Confirmed with teacher", "by teacher request" and "as you asked" are excluded, along with any badge holding them. So is any trace of the checks Claude ran before delivering. The skill calls all of these "the conversation showing through the artifact."

Claude is told to write the focus as a fact about the mathematics instead. The skill's example is "Two components: identifying coin values, and adding a mixed set of coins".